Release 1.62.0 of the Anthropic Go SDK, dated 2026-08-06, added the beta value `mid-conversation-tool-changes-2026-07-01`. Alongside that beta, the release listed support for four more capabilities: session budgets, the advisor tool, a pinned inference location, and automatic loading of skills from GitHub.